The diagnostics reference of the ad-manager skill in Anthropic's Small Business plugin puts conditions on three outcome metrics. Cost per result is the working number, but it is only meaningful if the result is defined the same way across campaigns. Cost per closed job is the number that matters, but it needs data from a CRM (customer relationship management system) and is often unavailable. Return on spend, which is revenue divided by spend, applies only to commerce with reliable purchase tracking.